**Checking whether an App Attest token exchange succeeded**

An attested mobile device that tries to trade an Apple App Attest assertion for Anthropic API credentials is either granted the exchange or denied. The Claude Compliance API states which in a string named `outcome`, and an unsuccessful exchange can also come with a short reason code in `reason`. Both fields sit inside `status`, an object that is optional and may be null, on the `platform_app_attest_authentication` entries returned by `GET /v1/compliance/activities`.